Anticipate Failure Modes is Phase 1 of the Adversity Response Planning skill in Anthropic's Bio-Research plugin. The researcher lists likely adversity scenarios for the project in five categories: technical failures, biological surprises, competition (being scooped), resource issues (funding, equipment, access) and timeline pressures. Each scenario then receives three ratings: its likelihood (Low/Medium/High), its impact if it happens (Low/Medium/High), and when it might surface (early/mid/late).